A graduate student is writing a survey of ways to measure AI systems that build applications. He is looking for a test that asks the question a user would ask, namely whether the finished app functions, and he wants a public one that his readers can look up.

ViBench matches that need. It is a vibe-coding benchmark from Replit's team, meaning a standard test for AI-generated apps, and it is public. What it scores is whether the generated app works.

Michele Catasta, President & Head of AI at Replit, presented ViBench at Anthropic's Code with Claude event in San Francisco as the way his team closed the gap between evals and how a model performs in production. The student can watch the recording from the session's page on claude.com.